**Forcing a restart after pushing a Claude Desktop update yourself**

*Q: We set `disableAutoUpdates` and install new Claude Desktop versions ourselves. People leave the app open for days on the old build. Any way to force it?*

For third-party deployments, v3.6556.1 (2026-10-22) added `installedUpdateEnforcementEnabled` and `installedUpdateEnforcementHours`. With `disableAutoUpdates` set and `installedUpdateEnforcementEnabled` set to `true`, Claude restarts into a version that was installed while it was open. `installedUpdateEnforcementHours` sets the wait, from 1 to 72 hours. Left unset, the wait is 72 hours, and the restart then happens once the app is idle. On Windows (MSIX), Claude may stay closed until someone reopens it.

The same release added a "Relaunch to update" notice on macOS, Linux and Windows (MSIX installs). It appears on devices with `disableAutoUpdates` set when a newer version is installed while the app is open.